**A pairing conversation: swapping a credential mid-task in Claude Managed Agents (Python)**

Two engineers are working with a Claude Managed Agents session (beta, header `managed-agents-2026-04-01`). Its only resource is one mounted GitHub repository, and its agent declares the GitHub MCP server.

**Priya:** The token I mounted is broader than it should be, and I have a fine-grained one ready. Do we start over?

**Tom:** No, a token can be rotated while the session runs. We need the resource's ID first.

```python
listed = client.beta.sessions.resources.list(session.id)
repo_resource_id = listed.data[0].id
```

**Priya:** It has the form `sesrsc_01ABC...`. Is index zero safe?

**Tom:** `data[0]` is the first resource in the list, and this session has only one. Now pass that ID positionally and give the session as a keyword.

```python
client.beta.sessions.resources.update(
    repo_resource_id,
    session_id=session.id,
    authorization_token="ghp_your_new_github_token",
)
```

**Priya:** I would have put `session.id` first, as in the list call.

**Tom:** For `update`, the resource ID leads and `session_id` is named. For sending an instruction, the session ID leads again.

```python
client.beta.sessions.events.send(
    session.id,
    events=[
        {
            "type": "user.message",
            "content": [
                {"type": "text", "text": "Commit the change to a new branch and push it."},
            ],
        },
    ],
)
```

**Priya:** So `content` is a list of blocks, even for one sentence.

**Tom:** Yes, one `text` block inside a `user.message` event.

**Priya:** And if the agent heads the wrong way on the pull request?

**Tom:** We use the session event stream. It lets us stream the events and steer the agent while it opens the pull request.